The `/draft-response` skill, which drafts customer replies in Anthropic's customer-support plugin, lists five moves for responding to an issue or bug. The reply acknowledges the impact on the customer's work, states what is known about the issue and its status, and provides a workaround if one is available. It then sets expectations for the resolution timeline and commits to updates at regular intervals.